Sending a support ticket to Claude for classification is the job of one function in Anthropic's ticket routing guide, and its spelling depends on the language:

- Python: `classify_support_request()` with the argument `ticket_contents`
- TypeScript, Go and Java: `classifySupportRequest()` with `ticketContents`
- C#: `ClassifySupportRequest()` with `ticketContents`
- PHP: `classifySupportRequest()` with `$ticketContents`

C# is alone in capitalizing the first letter of the function name, while PHP is alone in prefixing the argument with `$`.